**Saved `values.yaml`, work not yet finished**

Saving the edited file leaves one task open when you remove the direct route to Anthropic from a running Claude Enterprise MCP tunnel on Helm. By then the check that every pod uses the forward proxy must already have passed, and you have updated `networkPolicy.egress.anthropic` and taken the forward proxy out of `networkPolicy.egress.mcpServers`. The procedure ends only when you apply the change to the running tunnel stack.